**How many markers do ten Claude tool definitions need to be cached?**

One is enough. A developer whose agent passes ten tools to the Claude Messages API on each call doesn't have to flag them individually for prompt caching. A breakpoint on a tool caches that tool and all the tools defined before it, so marking the tenth definition covers the full set. The marker is the field `"cache_control": {"type": "ephemeral"}`, added to the final object in the `tools` array alongside its `name`, `description` and `input_schema`.